During code review, a senior engineer at a real-estate firm sees that a junior colleague has put the code that creates sign-in tokens for video tours directly inside the React Native phone app. The app uses Zoom Video SDK, and she needs to decide whether to approve the change.

The `zoom-video-sdk-react-native` skill, part of the partner-built Zoom plugin in the anthropics/knowledge-work-plugins repository, states a firm rule: "JWT generation must stay backend-side." A JWT is a JSON Web Token. The skill notes that Video SDK sessions use session tokens, and its description names "backend JWT token flows" as part of the kind of app it supports.

Under that rule she should reject the change and have the token-generating code moved from the mobile app to the firm's backend. The skill's `examples/session-join-pattern.md` page covers the tokenized join flow.